**Finding the record of an MCP proposal**

Anyone tracing how a Model Context Protocol (MCP) Specification Enhancement Proposal (SEP) changed over time reads the git history of its file, because that history serves as the proposal's record. A file's `Status` field is likewise the canonical statement of where the SEP stands. The files are stored in the GitHub repository modelcontextprotocol/modelcontextprotocol, under the directory named `seps/`.